Students on a coding-tutor product open practice sessions and wander off. Nobody closes them out, so storage climbs, and the developer is sketching a nightly cleanup job.

Self-hosted Claude Managed Agents on Kubernetes has a setting for the volumes of sessions that nobody archives: `dispatcher.retentionDays` in `cma-values.yaml`. The dispatcher, which gives each session its sandbox pod, can then delete a `/workspace` volume once the session's sandbox has been stopped for that many days. The chart's default is `0`, which turns this off.

```yaml
dispatcher:
  retentionDays: 30
```

A student who returns after the deletion gets a new sandbox without the session's files in `/workspace`, apart from new clones of its repositories. Days a sandbox spent stopped before the value was set count too, so the first deletions can come within about 5 minutes of applying it.